Is the job bigger than one context window, or is it routine work with a long cost tail? Those are the only situations where Anthropic saw delegation to cheaper Claude models come out ahead, the first on an internal defect-search benchmark and the second on an easy BrowseComp slice using earlier models. If either describes the workload, define a frontier-model orchestrator agent and lower-cost subagents, assigning a model to each, through multiagent orchestration in Claude Managed Agents.